**The cost of forgetting the wait tool on a thread**

Forgetting the wait tool for async tools when starting a message thread leads to a full replay of the conversation. The Claude Messages API doesn't let later requests on the thread, called continue requests, send `tools`, so a new thread has to be started with the tool declared. Since `tools` is then different, `thinking` blocks have to be left out on some models. All of this is avoided by declaring the wait tool on the thread's first request, the create request.